**Briefing: Omni's Code with Claude session on agentic analytics**

Omni cofounder and CTO Chris Merrick presented a Code with Claude session about the agentic harness that his company built for analytics. An agentic harness is the software around a language model that gives it tools and organizes its work on a task. A recording of the talk is offered on the session's page at claude.com.

*Omni's claims.* The company describes its harness as the best agentic harness for analytics. That ranking is Omni's own assessment. Omni says the harness is both tailored for Claude models and powered by them, and it puts the share of the platform's code written using Claude Code, Anthropic's coding tool, at 99%.

*What the talk covers.* Merrick shows three parts of Omni's engineering practice:

1. Architecture: how Omni structures its multi-agent system, meaning a system in which several agents share the work.
2. Tools: how the team designs the tools that its agents call, and how it sizes them.
3. Evaluation: how Omni evaluates effectiveness.

The 99% figure concerns how the platform's code was written, while the three topics concern how the analytics system is put together and assessed.